How much bigger should the output limit be? A drone-survey company is asking about its PHP service, which writes inspection reports, and about an agent that fixes flight-log parsing code. Both were sized for a model with reasoning switched off, and both are candidates for Claude Sonnet 5.6.

For coding, agent and document workloads that ran without thinking, the recommendation is to move to Claude Sonnet 5.6 and raise `max_tokens` by about 16,000 at `low` effort. Thinking can't be disabled on Claude Sonnet 5.6, and it uses output tokens, so the old limit has to cover thinking as well as the answer.

The parameter's spelling depends on the SDK: `maxTokens` in PHP and Java, `MaxTokens` in C# and Go. A report job with a limit of 4,096 would go to about 20,000. If the new limit is greater than 21,333, the SDK requires streaming the response.